"Taking over" is the term for editing the messages of the Claude SDK tool runner from inside your loop body. The tool runner is a beta helper that runs tools when Claude calls them and normally tracks the conversation itself. A takeover serves three purposes: you can construct the tool result in your own code, insert a follow-up message, or retry a turn by dropping the response and sending the request again. Each SDK language exposes its own method for this, so check which call applies to yours.